**Q: Code Review, PR Steward, Claude Approvals: I keep mixing these up. Which one does what?**

All three are parts of Claude Ship, and each handles a different job on a pull request (PR). Code Review finds issues on the PR. PR Steward pushes fixes. Claude Approvals approves under team policy, until the PR is ready to merge. As of Anthropic's article "The path to an AI-native SDLC," published December 17, 2026, PR Steward and Claude Approvals were both labeled beta. A way to remember the order is find, fix, approve: Code Review, then PR Steward, then Claude Approvals.